Tomasz's gateway keeps a table of signing secrets keyed by subscription ID. It works for established subscriptions, but the very first request for a new one arrives with an ID missing from the table, so his lookup finds nothing.

This is expected under the MCP Events extension (SEP-3415, created 2026-10-05, status Final). On a first webhook subscribe, the server sends its verification challenge, a nonce the endpoint echoes to prove it wants deliveries, while `events/subscribe` is still being processed. The `X-MCP-Subscription-Id` header therefore carries an `id` that the receiver hasn't been given yet.

Instead of selecting by `id`, the gateway checks the signature against the secrets registered with it that are not yet associated with an `id`. It echoes the nonce only if one of those verifies. Tomasz's gateway MAY record the header's `id` against the matching secret immediately, without waiting for the subscribe response.